**Paths A, B and C: connecting MongoDB to a Claude Managed Agent**

The Claude Cookbook recipe "Fraud Review Agent with MongoDB Atlas and Claude Managed Agents" names three connection paths and weighs them this way:

- **Path A**, a host-side custom tool, keeps the query set fixed and the secret in your backend. It is the safest default.
- **Path B**, `pymongo` inside the sandbox, hands the sandbox direct database access and is meant only for self-hosted sandboxes.
- **Path C**, a self-hosted MongoDB MCP server, gives the agent the broadest query surface, but you must run a server.

When in doubt, the recipe advises staying on Path A.